**Q: Medallion does provider credentialing, so Claude Tag must be looking at individual providers' or patients' cases there, correct?**

No. At Medallion, Claude Tag operates at the policy level. The questions it answers in Slack are about payer rules and process, not individual patients or providers, which keeps the workstream free of protected health information (PHI). A typical topic is which payers require a minimum number of credentialed providers before a group can enroll. As of Anthropic's September 14, 2026 article on healthcare uses, Claude Tag was in beta and not yet covered by Anthropic's Business Associate Agreement. Medallion CTO Armaan Sarkar named the choice of PHI-free workstreams as one reason the company was comfortable with the rollout.